Public files are one of two kinds of content that may be opened to an MCP App through a wildcard origin rule. The other is an API that checks a token attached by the app to every request and responds with `Cache-Control: no-store`. The limit exists because MCP Apps belonging to other Claude connectors match the same rule and can read what comes back, which is also why `Access-Control-Allow-Credentials` must not be returned. Within those limits, iOS requests get through once the infrastructure allows an `Origin` matching `*.claudemcpcontent.com` and sends back the corresponding `Access-Control-Allow-Origin` header.